**`runId` on a task-notification origin (TypeScript Agent SDK)**

`runId` identifies which run of a background task produced a notification. In the TypeScript Agent SDK, v0.3.292 or later, one `task_id` can cover several runs, for instance when Claude resumes a subagent, and every run has its own `run_id`. When a run's notification reaches your session as a user message, `runId` on that message's `task-notification` origin holds the same value. A notification may arrive after the next run has started, and it still carries the earlier run's ID. Compare `runId`, not `task_id`, to attribute a turn to a run.

```typescript
{ kind: "task-notification"; runId?: string } // excerpt of SDKMessageOrigin
```